**Didn't the May 2026 Digital Omnibus deal finalize the EU AI Act changes?**

Not yet, as the AI Governance Currency Watch in Anthropic's claude-for-legal repository recorded it on 2026-05-10. The May 7, 2026 agreement was provisional. According to the file, it moved the national sandbox deadline to August 2, 2027, shortened the transparency grace period to 3 months (new deadline December 2, 2026), added a prohibition on AI-generated NCII/CSAM (non-consensual intimate imagery and child sexual abuse material), and settled the high-risk deferrals. The final text was still pending formal adoption by the Council and Parliament, so the entry carries the tag `[verify adoption status]`.